A farm cooperative's Go scheduler requests crop summaries from the Claude API. The developer assumed that no call could block for more than 10 minutes and sized the job's time slot on that basis. One night a single `client.Messages.New()` call ran well past it.

The Anthropic Go SDK has two default 10-minute limits, and both apply to each attempt, not to the whole call. The first times out a non-streaming Messages attempt. The second is how long the default HTTP client waits for response headers, on any request to the Claude API. Because `client.Messages.New()` retries timeouts, up to two times by default, one call can span three attempts.

To bound the call as a whole, pass a context with a timeout as the first argument. It does not restart on a retry.

```go
ctx, cancel := context.WithTimeout(context.Background(), 5*time.Minute)
defer cancel()
```